**Interview synthesis when plugins are managed by an admin**

A researcher whose admin controls plugins may find that the design skills for Claude Cowork aren't available yet. That doesn't block interview synthesis: an ordinary prompt asking Claude to cluster transcripts into themes with quotes does the job with no plugin installed. What the researcher is missing in the meantime is a bundle of skills for accessibility review, design critique, handoff specs and research synthesis, which ships as the Design plugin.